**Q: I'd like to practice connecting a remote MCP server to Claude, but I don't have one yet. Is there something I can test with?**

Yes, an example remote MCP (Model Context Protocol) server is available for following along:

```text
https://example-server.modelcontextprotocol.io/mcp
```

Open Settings in Claude Desktop or Claude in the browser and click "Connectors". Click "Add" at the top-right, select "Add custom connector", paste the URL into the dialog and click "Add". A Custom Connector is Claude's bridge to a remote server. After connecting, click the "Add files, connectors, and more /" indicator in the message input area, hover over "Connectors", and look for "Add to Example Remote Server".